**I'm new to the Claude API. Can I find out how big my prompt is, and roughly what it will cost, without actually sending it for an answer?**

You can, with token counting. Tokens are the units in which input is measured and priced. The TypeScript SDK has a method for this, `client.messages.countTokens(...)`, which counts a request's input tokens before you send the request itself.

Give it the model along with the `messages` and `system` prompt you plan to use, then read `input_tokens` from the result. Multiplying that number by the model's per-token input price gives an estimate of the input cost, so you know the figure before calling `client.messages.create`.